**Q: Why did Anthropic put so much emphasis on controls when it announced the HCLTech deal? I expected more talk about speed.**

The emphasis follows from the industries HCLTech serves, which include financial services, manufacturing, life sciences and healthcare, and telecom and media. Anthropic's announcement of October 21, 2026 said that in these environments a mistake is expensive, and that every change needs to be reviewed, logged, and approved. It described the Anthropic–HCLTech partnership as built to put Claude into that work with the controls designed for those environments. Anthropic also said HCLTech was designing each place where it brings in Claude with guardrails and human review.